An engineering manager has a Claude agent in Notion that his whole department wants to use. Support staff should be able to ask it questions, a few leads should be able to start its work, and only two people should be able to change how it is set up. One on-or-off sharing switch would not cover that.

Notion's External Agents feature, built on Claude Managed Agents from Anthropic, separates these levels. Product manager Eric Liu described a set of different access permissions: some people can only chat with an agent, some can trigger it, and some can edit it. Because each agent starts private and must be shared explicitly, the manager shares his agent and gives each group the level that fits: chat for support staff, trigger for the leads, edit for the two maintainers.